**Which Claude models support token counting on bedrock-runtime?**

*I thought every Claude model let you count tokens before a request. We use Amazon Bedrock (bedrock-runtime) and want to count for Claude Opus 4.7. Are we covered?*

Claude Opus 4.7 is not covered on that platform. On Amazon Bedrock (bedrock-runtime), token counting, which estimates a message's input tokens before sending, is available for four models only:

* Claude Opus 4.6
* Claude Opus 4.5
* Claude Sonnet 4.6
* Claude Haiku 4.5

For these four, counting goes through Amazon Bedrock's `CountTokens` API. The all-models coverage you have in mind applies to other platforms, including the Claude API, Claude Platform on AWS, and the Amazon Bedrock offering that is separate from bedrock-runtime.